**What details come back with a route from the Rome2Rio plugin for Claude? Times, prices, timetables?**

The Rome2Rio listing in the Claude marketplace promises door-to-door route options, each with travel times, connections and estimated prices. Note the word "estimated": the listing presents those prices as estimates.

Timetables come with a condition. The listing says that Rome2Rio also shows schedules and ticket details "when available", so you should not expect them for every route you ask about. For a given trip, you may get the route options with their times, connections and estimated prices, while schedule and ticket information appears only if it is available for that trip.